**Running a check script automatically around Claude's shell commands**

Priya maintains a build system and keeps typing reminders to Claude Code to run her safety script before any shell command. She wants this to happen without her asking. Claude Code hooks fit, because they run automatically at set points in a session. She defines one in a JSON settings file, nested three levels deep:

1. The **hook event** is the lifecycle point to respond to, such as `PreToolUse` or `Stop`.
2. The **matcher group** filters when it fires, such as "for the Bash tool".
3. One or more **hook handlers** run on a match. A handler is a shell command, HTTP endpoint, MCP tool, prompt, or agent.

```json
{
  "hooks": {
    "PreToolUse": [
      {
        "matcher": "Bash",
        "hooks": [
          {
            "type": "command",
            "command": "/path/to/check.sh"
          }
        ]
      }
    ]
  }
}
```

Here `PreToolUse` is the event, `"matcher": "Bash"` defines the group, and the inner object is the handler.